A budget analyst has written a small program that looks up figures in her spreadsheets. For now she runs it by hand and pastes the results into Claude, and she would like Claude to call it directly.

In Claude Desktop, a program like this can be added as a local MCP server, a connector that runs on the user's own computer. Users add one under **Settings**, then **Developer**. On Claude for Government, the **Let members add their own connectors** switch on the Config page controls whether end users may do this, and it is off by default, so she needs an administrator to turn it on. The administrator should know what that permits: local MCP servers run as programs under the user's own account, outside both the sandbox virtual machine and the Code session sandbox.